An IP paralegal has a name for a new furniture line and wants to gather everything before starting, so the check doesn't stall. In the ip-legal plugin of Anthropic's claude-for-legal repository, the `/ip-legal:clearance` skill runs intake once, as a single batch of five questions, so a quick job isn't dragged out. It asks for the proposed mark (exact spelling, stylization, and whether it is a word mark, logo or both) and the goods or services. It asks for the Nice classes, the international classes; if she doesn't know them, Claude suggests likely ones and confirms before searching. It asks for jurisdictions (US / EU / UK / Madrid / specific countries), defaulting to `Registered in` from the practice profile. Finally it asks how the mark will appear in use: taglines, adjacent product names, trade dress or design elements. Claude then waits for her answer.